**macOS 14 minimum and the denied apps list**

A Mac running a version older than macOS 14 stopped meeting the requirement for one Claude Code feature on December 7, 2026. On Macs that do qualify, the feature began turning down apps that are on the Claude desktop app's denied apps list. The feature in question is computer use, and both restrictions were part of Claude Code 2.1.339.